Vaults hold the credentials that Claude Managed Agents (beta) sessions use, and their placement matters on Claude Models on Google Cloud (Anthropic managed). Access there is controlled by Google Cloud IAM, and an IAM role applies to every workspace in the project. Vaults with different trust levels therefore belong in separate Google Cloud projects. Putting a sensitive vault in its own workspace while leaving it in the same project does not place it outside the role's reach.